Neither JSON outputs nor strict tool use requires the other. These are the two structured outputs features of the Claude API: JSON outputs (`output_config.format`) set the response format, and strict tool use (`strict: true` on a tool) validates tool names and inputs against a schema. A request may carry JSON outputs alone, strict tool use alone, or the pair together.